To try a different Claude Code terminal renderer for a single session without editing the saved `tui` key, set an environment variable. For the flicker-free fullscreen renderer, use `CLAUDE_CODE_NO_FLICKER=1`. To switch fullscreen off, use either `CLAUDE_CODE_DISABLE_ALTERNATE_SCREEN=1` or `CLAUDE_CODE_NO_FLICKER=0`. These values win over whatever `tui` says in a settings file. If the two variables are present together, the result is that fullscreen is off.